**`classifierContext` from hooks configured in Claude Code**

A `classifierContext` note is short text that a `PostToolUse` hook sends to Claude Code's auto mode classifier (v2.1.236 or later). When the hook comes from a settings file, a plugin, a skill or agent frontmatter, the classifier treats the note as unverified, application-provided context. The note never establishes user intent. If it says that you approved or requested something, the classifier checks the claim against your own messages in the conversation.